**Q: How does /claim-chart keep shakier infringement theories from looking as solid as literal matches?**

Three patent-mode guardrails in the `/claim-chart` skill, from Anthropic's claude-for-legal repository, address this. Under claim construction candor, every construction-dependent row (one that turns on how a disputed term is construed) states the construction assumed and the construction under which the mapping fails. Under DOE candor, a doctrine-of-equivalents mapping is not treated as equivalent to a literal one, and prosecution history estoppel and dedication-to-the-public risks are flagged per element. The third guardrail keeps indirect infringement separate: induced and contributory infringement must not be folded into direct-infringement rows.